Every few weeks Malik, who administers the Claude organization at a game studio, finds credentials that he doesn't remember anyone requesting. He would like a running list of each new one as it appears.

The Claude Compliance API fits, since its activity feed writes a `platform_api_key_created` activity when an API key is created. Malik polls for that type:

```
GET /v1/compliance/activities?activity_types[]=platform_api_key_created
```

The field `api_key_id` holds the tagged ID of the created key. Three more fields are optional: `principal_id` and `principal_type` describe the identity that an identity-linked key acts as, and `scope` says where the key belongs. His script has to tolerate their absence. It should also keep paging until `has_more` is `false`, because a page can hold fewer than `limit` activities while more remain.